**Q: Leaving Claude Mythos Preview. Which target model keeps the reasoning in my existing conversations?**

Only Claude Fable 5 and Claude Mythos 5 do. A switch from Claude Mythos Preview to any other model means the thinking blocks, which hold reasoning from earlier turns, are dropped for that request and the new model answers without them.

Fable 5 and Mythos 5 have a fixed list of blocks they read: each other's, Mythos Preview's, Claude Opus 5's, and those of Claude Opus 4.8, Claude Sonnet 5, Claude Haiku 4.5, and earlier Opus, Sonnet, and Haiku models. Models outside that list, such as Claude Fable 5.1 or Claude Opus 5.5, produce blocks that Fable 5 and Mythos 5 can't read.